**Q: `oauth_anthropic_creds` versus `custom_connection`: who supplies the credentials in each?**

These are two of the auth types that Claude's MCP client supports, and they differ in where the credentials come from. With `oauth_anthropic_creds`, the partner provides its `client_id` and `client_secret` to Anthropic, and access is gated by user consent. With `custom_connection`, the user supplies the URL and credentials at connect time, an arrangement that the auth reference in Anthropic's `build-mcp-server` skill describes as "Snowflake-style". For either type, that reference lists the same contact address: `mcp-review@anthropic.com`.